`x-mcp-header` is the tool schema property that marks a parameter to be exposed as an `Mcp-Param-{Name}` HTTP header under Model Context Protocol (MCP) SEP-2243, created 2026-02-04 for the Streamable HTTP transport. Its names must be unique within a tool definition, and the comparison ignores case. A client MUST reject a tool definition in which two properties both carry `"x-mcp-header": "Region"`. It MUST also reject one that pairs `"x-mcp-header": "Region"` with `"x-mcp-header": "REGION"`. The SEP is Final; the current MCP specification holds the authoritative requirements.